### Network and connection errors in Claude Code

Network and connection errors are a group of Claude Code runtime errors, and `Unable to connect to API` is one of them. Most mean one of two things: a request from Claude Code failed to reach its destination, or something located between Claude Code and the API altered the response on its way back. Their origin is usually your local network, proxy, or firewall, or the cloud environment's network policy. Some errors in the group also have a local cause, such as a failed archive write.